A cost estimate that applies one discount to cached input across all Claude models will be wrong, since three different rates exist. Paying 2.5% of the base input price applies to Claude Fable 5.2 and Claude Fable 5.1. A 5% rate covers Claude Sonnet 5.5, Claude Sonnet 5.6, Claude Opus 5.5 and Claude Opus 5.6, and 10% applies to the remaining models. The charge in question is the prompt cache read price.